Tomás maintains an internal dashboard for a university's administrative staff, and one column, meant to show how often colleagues open artifacts shared with them, is blank for everyone. He has spent an afternoon hunting for a parsing bug.

His code is fine. The column reads `chat_cowork_unified_metrics.chat.distinct_shared_artifacts_viewed_count` from List User Activity (`GET /v1/organizations/analytics/users`), the per-user analytics endpoint available to organizations on a Claude Enterprise plan through an API key with the `read:analytics` scope. The `chat_cowork_unified_metrics` object covers activity recorded with Chat and Cowork unified turned on, that is, Cowork's features inside claude.ai chat. This particular field always comes back null, because shared-artifact views are not currently measured. Tomás can drop the column or label it as unmeasured. Displaying zero would wrongly suggest that nobody viewed anything.